Whenever the booking site of a ferry line misbehaves, its developers discuss the problem in a Slack channel, then one of them pastes code into a separate Claude window and carries the answer back. They would rather have Claude present where the conversation happens.

Claude Tag fits: it is Claude working as a teammate in Slack. What Claude can use there is described by a Claude Tag Bundle, a named set of access, such as connectors and repositories, that Claude can use in a Slack channel or workspace. A Bundle named for the booking team could hold the site's repository, so Claude has it available in that channel.

To manage this from code, the Claude Tag API uses Enterprise Admin API key scopes: `read:claude_tag` reads Slack settings and Bundles, and `write:claude_tag` changes Bundles and attaches or detaches them.